A sales operations analyst notices that her reps ask their AI tool general questions, because it knows nothing about their pipeline. Anthropic's guide "Deploying Claude across your organization" advises connecting systems and data sources early in a Claude Cowork rollout, with 1-2 core systems linked in Month 1. Pre-built plugins, it says, are much more useful when they work with real data and organizational context: a sales plugin that reads the team's most critical Salesforce dashboard is "categorically more useful than one that doesn't." In the guide's adoption levels, Level 0 is plain chat and Level 1 is the target for champions in the first month. Connected systems are what make Level 1 possible, and without them users stay stuck at Level 0.